Ussama Baggili is a partner at the professional services firm PwC, where he leads the legacy and mainframe modernization practice. He built systemized Claude Code workflows there, and those workflows spread into a firm-wide training initiative. When Anthropic published its customer Q&A with Baggili, it reported that a 30,000-person training rollout was underway across PwC.